**The Learning Commons Knowledge Graph in Anthropic's lesson-planning skill**

The GitHub repository anthropics/k12-teacher-skills holds the agent skills included with Claude for Teachers. One of them, `k12-lesson-plan-creation`, builds standards-aligned lesson plans. Its reference file `learning-commons-kg.md` sets out, subject by subject, which calls to make to the Learning Commons Knowledge Graph, a connector that gives Claude access to academic standards across all 50 states.

The file applies in Step 2 of the skill, and only when the Knowledge Graph tools are available. Without them, the file is skipped entirely and the fallback in SKILL.md Step 2 takes over. When the graph is connected, using it is mandatory, and the file labels a failure to call it a critical failure.

Every subject begins by resolving the academic standard with `find_standard_statement`, which receives `academicSubject` and `jurisdiction` (the U.S. state) whenever those are known. The tool `find_curriculum_lessons` is never to be used to locate a standard.

For mathematics, seven tools are listed:

- `find_standard_statement`
- `find_standards_progression_from_standard`
- `find_misconceptions_for_standard`
- `find_learning_components_from_standard`
- `list_standards_for_mathematical_practice`
- `find_curriculum_lessons`
- `find_materials_for_lesson`

The calls come before any drafting. What they return reaches the chat only through the draft's one-line read-back of the standard. The skill rules out presenting a summary of results.

If the graph is not connected, the skill directs Claude to draft the math lesson from best knowledge and to add this footer: "Generated without the Learning Commons Knowledge Graph. Standards and misconceptions reflect general best practice."